A freelance developer has been hired to build a small note-taking app that runs inside the Zoom client, and on day one she needs to know which release of Zoom's JavaScript library to put in her dependencies. The partner-built Zoom plugin for Claude, in the GitHub repository anthropics/knowledge-work-plugins, answers this in the SDK version migration guide of its zoom-apps-sdk skill. That guide recommends the Zoom Apps SDK package `@zoom/appssdk` at v0.16.26 or later, which it describes as the latest stable version.

Following the guide, she declares the dependency in her package.json like this:

```json
{
  "dependencies": {
    "@zoom/appssdk": "^0.16.26"
  }
}
```

The caret form `"^0.16.26"` is what the same guide calls minor pinning. It rates that strategy as medium risk and suggests it for active development, which fits a project that is just starting.